**Getting every user into the right groups after a Claude IdP change**

All users need to be assigned in the new identity provider (IdP) with the correct groups, across every connected Claude and/or Claude Console organization. To get there, once the old connection is deleted, the administrator follows the single sign-on setup steps and configures JIT or SCIM provisioning, enabling group mappings if they are needed. If applicable, the result can be checked afterward: the view of which users have synced to the directory, and whether their groups are right, is reached by clicking "Manage SCIM".